**Linking a toolset to an MCP server on `anthropic_beta_agent`**

An agent managed with the Anthropic Terraform provider lists its MCP servers in `mcp_servers` and configures their tools separately in `tools`. The two lists are joined by name. A toolset has to use a name that matches a server in the `mcp_servers` array, written as a string of 1-255 characters. The link is also needed in the other direction, since a server that no `mcp_toolset` references is rejected. On the `anthropic_beta_agent` resource, the attribute carrying this name is `tools.mcp_toolset.mcp_server_name`.

```terraform
tools = [{
  mcp_toolset = {
    mcp_server_name = "my_server"
  }
}]
```